**A prototype for a print shop with no magnifier yet**

Halfway through a prototype that operates a print shop's job queue, a developer has written full-screen capture, clicks and typing, but nothing that crops a region at full resolution. Whenever Claude Opus 5.5 asks for a closer look, her code returns an error. She would also like the tool definition cached across the loop.

Both needs are met in the single entry that declares the computer use toolset on the Claude API:

```json
{
  "type": "computer_toolset_20260801",
  "configs": {
    "zoom": { "enabled": false }
  },
  "cache_control": { "type": "ephemeral" }
}
```

`zoom` is the member tool for close-up captures, and it is on by default, so an environment that lacks it should withhold it through `configs` instead of returning errors. The `cache_control` value places a prompt caching breakpoint at the toolset definition. The other 16 members stay enabled.